**I want Claude to give me a weekly literature roundup. Where do I begin?**

Begin by doing the job once, by hand, in a single Claude chat. That is how the Claude Academy course AI Fluency for Scientists (beta) starts its weekly report exercise. Ask for the most interesting news, new papers and preprints from the past week related to your work, with a link and a date for each. Respond with feedback such as "I already knew about these" or "this one is outside my area." Next, ask what else you might not think to look up but should keep tabs on, and have Claude pull those in. Finally, request one idea for something you might do differently in your work, and tell Claude what would make that idea more helpful.